**Q: My PHP check for plugin scans with the reason `credential-exposure` just stopped firing. No exception, nothing in the logs. What happened?**

The value's spelling changed. In version 1.21.0 of the Anthropic PHP SDK (2026-12-14), the plugins field `content_scan.reason` became an enum, and its values moved from kebab-case (words joined by hyphens) to snake_case (words joined by underscores):

```
old: credential-exposure
new: credential_exposure
```

Code that compares against the old strings stops matching and raises no error, which explains the silence. Search your code for every comparison on `content_scan.reason`, not only this one, and switch each to the snake_case value.